A quality assurance lead is told that his developers will soon produce far more code with AI help, and he asks whether review standards must loosen to cope. One data point comes from Sachin Malhotra, an engineer on Anthropic's Continuous Integration (CI) team. In his August 18, 2026 article on Claude Tag as a CI/CD first responder, he wrote that Anthropic's software engineers on average shipped 8x as much code per quarter as they did from 2021 to 2025. He said the company had kept the quality bar high through three rules: every PR has a named human owner, every change requires approval to merge, and every change goes through the same set of CI gates. His answer to the added volume was agentic CI.